**What auto mode does in Claude Code**

*I assumed Claude Code's "auto" mode was just another name for skipping all permission checks. Is that right?*

No, that describes `bypassPermissions`, which runs everything without asking. With `permissions.defaultMode` set to `"auto"`, Claude Code drops the routine prompts but adds a check: before actions like shell commands and network requests execute, a background classifier verifies that they line up with what you asked for.

To start new sessions in auto mode, set it in `~/.claude/settings.json`, because `auto` has no effect from project or local settings:

```json
{
  "permissions": {
    "defaultMode": "auto"
  }
}
```

Permission rules still sit on top of auto mode, so anything matched by a `deny` rule is blocked.